**My manager wants Claude API costs held to $5,000 a month on our Scale-tier account. What do I click?**

Set your own monthly spend limit in the Claude Console:

1. Open Spend limits at `platform.claude.com/spending/spend-limits`.
2. Find your organization's **Monthly spend limit** and click **Adjust limit** or **Set limit** beside it.
3. Enter the new value.

The value can't exceed your current usage tier's cap. Scale's cap is $200,000 USD per calendar month, so $5,000 fits. The same figure wouldn't be allowed on Build ($1,000 cap) or Start ($500 cap). Once usage reaches the limit you set, requests return HTTP 400 with error type `invalid_request_error`.